$0.10 per million tokens is the rate Claude Code 2.1.296 applies to cache reads on Sonnet 5.5, half the earlier $0.20. Cache read prices vary from model to model, so this number does not carry over to others. Four places in Claude Code picked up the lower rate: the SDK's cost figures, the `--max-budget-usd` flag, the status line and the `/cost` command.